**Where the value for `subject_prefix` comes from**

An Anthropic federation rule for a SPIRE workload has to match that workload's identity, so its `subject_prefix` uses a SPIFFE ID such as `spiffe://prod.example.com/ns/inference/sa/worker`. SPIRE ties that ID to the running workload through runtime selectors, for example `k8s:ns:inference`. The record linking selectors to the ID is the registration entry, and every SPIRE workload that calls the Claude API must have such an entry.